After running /start in Claude Cowork, Beatriz, who manages a design studio, spent a while correcting it: drop the recurring lunch, put client reviews first, keep agendas shorter. The result was what she wanted, and she didn't want to repeat those corrections next week.

A plugin skill such as /start, from the Productivity plugin, is a starting point. She can customize it with her own practices and expertise, or save what she has done in the task as a skill of her own. At the end of the task she tells Claude:

```
Make what we've done in this task so far into a skill, or edit the /start skill with my feedback.
```

It takes a few minutes of conversation, and the skill runs with her standards from then on.